Is there some pairing of model and cloud where the "beta" label disappears? The lead developer of a dog-walking marketplace spent an afternoon hunting for one. His agent merges walkers' route files using a shell and file editing, and he figured an older model or a different provider might carry a more settled status.

No such pairing exists. The capability he relies on is the agent toolset of Claude Managed Agents, the built-in tools (`bash`, `read`, `write`, `edit` and others) that Claude uses autonomously in a session. It is in beta on every model, from `claude-haiku-4-5-20251001` to `claude-opus-5-6`. It is also in beta on each of its platforms: the Claude API, Claude Platform on AWS and Amazon Bedrock.

One real platform difference is separate from status: on Amazon Bedrock, the web fetch and web search tools are not available.